"Why did my client call the backup twice?" asks the developer of a sailing-navigation quiz app, looking at a trace. Claude declined a quick-reply question, the backup model returned a 429, and then another call went out that nobody had coded.

The extra call came from the SDK's refusal fallback middleware, which handles client-side fallback on the Claude API. When a fast mode request (`speed: "fast"`) is refused and the fallback entry omits `speed`, the middleware retries at `"fast"`. Should that retry get a 429 or 529 error, the middleware sends it one more time with `speed` removed.

Two cases differ. An entry with an explicit `"fast"` stays fast only, so it gets no attempt without `speed`. And a model with no fast mode returns a 400 error to the fast retry. Setting `speed` to `null` on each entry is the recommended setup.